**Q: Sentry autofix quickstart: who actually opens the PR, and can the agent's wording close unrelated issues?**

The host server opens it. In this anthropics/claude-quickstarts project, `open_pull_request` is a custom tool that the host answers using its own GitHub token. The repository, the base branch and the `Fixes` line (such as `Fixes SHOP-1A`) come from the server's config and the Sentry webhook.

As for stray closures, the host reads the agent's text the same way Sentry's and GitHub's own parsers would. If a title or body would close another issue, for example `Closes #12`, or `Fix the crash` followed a few words later by `BILLING-7`, the host defuses it. If a branch's commit messages would close another issue, the host refuses the branch.